A failed Custom UI license check need not stop an app built on the Zoom Meeting SDK for Windows, in the view of the Zoom plugin for Claude. Logging a warning and carrying on is described as safe: a truly missing license shows up as errors on actual API calls, and modern SDK licenses may include Custom UI by default. The official SDK demo is stricter and aborts on any result other than `SDKERR_SUCCESS`. The check in question is `HasLicense()` on `ICustomizedUIMgr`, called in the demo as `m_pCustomUIMgr->HasLicense()`.